A tutoring company opened its HubSpot account last week, and the founder asks for a customer feedback report. HubSpot returns no support tickets at all. Is something broken?

The review-reputation skill in Anthropic's Small Business plugin tells Claude not to treat that result as an error. Test portals and new accounts legitimately have 0 tickets, and surfacing a warning creates noise and erodes trust. The skill's gotchas file marks this message as the bad response: "⚠️ HubSpot returned 0 tickets. Check your connection or permissions."

Claude is told instead to record the count in the report's Sources section and continue:

```
HubSpot tickets: 0
```

A connector issue is flagged only if authentication itself fails, so the founder sees the count rather than a warning about a connection that is working.